CAPA (corrective and preventive action) closure time and first-pass yield appear together as a pair of metrics in the Claude for Manufacturing plugin. They are the measures listed for the skill that handles the step between finding a bad part and fixing the reason for it. That skill, which proposes ranked causal chains and drafts the 8D, is `root-cause-capa`.